`&result` is the last argument in an Anthropic Go SDK `client.Post` call to an undocumented endpoint, and it points at the variable that receives the response. The variable's type is your choice among four: `[]byte`, `*http.Response`, an object that `encoding/json` can deserialize, or a model defined in the library. This example declares it as a byte slice.

```go
var (
	params map[string]any
	result []byte
)
err := client.Post(context.Background(), "/unspecified", params, &result)
if err != nil {
	panic(err.Error())
}
fmt.Println(string(result))
```